**Q: Our design group lives in Miro. If I sketch out a plan on a Claude whiteboard, am I stuck rebuilding it there by hand?**

No. Claude Whiteboards (in beta) has a "Send to" option for continuing work on a board in another tool, and Miro is one of its destinations. You can send a board to Lucid, Miro, and Zoho Vani, and Anthropic is adding more destinations over time.

One way to work is to think the plan through with Claude on the whiteboard, then use "Send to" and carry on in Miro with your design group.